**A teammate told me invoiced organizations can publish a Linked billing app with zero prerequisites. Can I publish now and sort out client authentication afterward?**

Your teammate overstated it. Client authentication must be set up before you publish, and invoiced billing doesn't change that order.

Invoiced billing means Anthropic invoices your organization for API usage and you don't buy prepaid credits. For a Linked billing app in the Claude Platform OAuth beta, it removes Anthropic's review, the domain proof, the need for a homepage, and the redirect URI rule. Client authentication isn't among the things waived. Set it up first, then click **Publish app** in the Claude Console and click **Publish app** again in the dialog box. The app is live right after that.